Mei runs research operations at a small consultancy. She is happy for her agent to search local files without stopping, but she wants it to check with someone before it pulls a page from the internet.

The setting she needs is `permission_policy`. On the `anthropic_beta_bedrock_agent` resource of the Anthropic Terraform provider (a Managed Agents agent on Amazon Bedrock; the provider is in public beta), the `grep`, `read` and `web_fetch` entries under `tools.agent_toolset_20260401.configs` each accept this optional attribute. It controls whether calls to that tool are auto-approved or require confirmation. Its nested attributes, all optional, are `always_allow`, `always_ask` and `auto`. Since each tool carries its own policy, Mei can treat the two tools differently:

```terraform
tools = [{
  agent_toolset_20260401 = {
    configs = [
      { grep = { permission_policy = { always_allow = {} } } },
      { web_fetch = { permission_policy = { always_ask = {} } } },
    ]
  }
}]
```